**Q: What's the npm package for putting Zoom meetings into a React Native app?**

The package is `@zoom/meetingsdk-react-native`, the React Native wrapper for the Zoom Meeting SDK. The partner-built Zoom plugin for Claude, kept in the GitHub repository anthropics/knowledge-work-plugins, includes a Meeting SDK skill with a React Native setup guide, and its first step is this install command:

```bash
npm install @zoom/meetingsdk-react-native
```

Installing the wrapper is only the start. The same guide goes on to cover support limits, alignment with the native iOS and Android Meeting SDK versions, provider initialization and platform prerequisites.